"Your Claude account is connected, but it doesn't have access in this organization yet, usually because it needs a seat that includes Claude Code" is a Claude Tag reply in a Slack DM. It means your seat doesn't qualify for one-to-one DMs, which need a seat with Claude Code or, on the Enterprise plan, Cowork access on a **Standard** seat or a usage-based **Chat** seat. Ask whoever manages your organization's Claude account at claude.ai about your seat assignment, and mention Claude in the DM again once it's added. Until then, `@Claude` keeps working in channels.